A support-tools developer named Hiro watches his self-hosted sandbox and sees a new job appear even though nobody started a new session that morning. He suspects a bug in his setup.

There is an ordinary explanation. In a self-hosted environment on the Claude API, work items enter the queue at two moments: when a session is created, and when a long-dormant session receives a new message. A customer writing to a session that had been quiet for a long time would produce the kind of item Hiro saw.

The environment worker then polls for that work and executes it in a self-hosted sandbox. It does so through the beta Poll for Work endpoint, `GET /v1/environments/{environment_id}/work/poll`, which the pre-built worker in the SDKs and CLI calls automatically.